`SUBAGENT_CATALOG` is the single Python dict that makes up the whole sub-agent library in Anthropic's Agent SDK workshop (anthropics/agent-sdk-workshop). Each key is the name of a sub-agent, meaning a specialist that the main agent delegates to. Each value is the `AgentDefinition` that configures that sub-agent. The dict is declared like this:

```python
SUBAGENT_CATALOG: dict[str, AgentDefinition] = {
    ...
}
```

Adding an entry to `SUBAGENT_CATALOG` creates a new sub-agent.